A catering order bot written in TypeScript needs each reply as an object with fixed fields for dishes, head count and date. The developer has been pulling JSON out of the reply text by hand, and hoped to add a format once the conversation reached the ordering stage. The bot uses the SDK helper for message threads (Claude API beta, header `message-threads-2026-08-12`), which keeps the conversation on the server and sends only new messages.

Structured output works with the helper, but the timing matters. Give the output format when you create the helper, because a later turn can't change it. The order format therefore has to be decided before the first message. To get the parsed result in TypeScript, call `thread.parse(...)` for the turn. The Python SDK uses the same call, `thread.parse(...)`.